# Variable or flag? Setting key, workspace and host for `ant`

Three inputs shape where a request from the `ant` CLI lands on Claude Platform: the API key, the workspace and the API host. Each has an environment variable, suited to a value that you reuse, and a per-command option.

| Input | Reusable | One command |
|---|---|---|
| API key | `ANTHROPIC_API_KEY` | `--api-key-stdin`, with the key piped in |
| Workspace | `ANTHROPIC_WORKSPACE_ID` | `--workspace-id` |
| Host | `ANTHROPIC_BASE_URL` | `--base-url` |

**Key.** Keys come from the Claude Console at https://platform.claude.com/keys/api-keys. Put the everyday key in the variable. Choose `--api-key-stdin` when another key should apply to a single run only.

**Workspace.** A personal or service account key scoped to the organization needs a workspace specified, and the value has to be a `wrkspc_...` ID. If most of your commands target one workspace, set the variable, which the CLI reads automatically. If the target changes from call to call, use the flag:

```bash
ant messages create \
  --workspace-id wrkspc_01... \
  --model claude-opus-5-6 \
  --max-tokens 1024 \
  --message '{role: user, content: "Hello, Claude"}'
```

**Host.** Either form points the CLI at a different API host, with one exception that should steer your choice. In the latest `ant`, a command that passes `--profile` (selecting a named, stored sign-in) and has no key or token piped to it pays no attention to `ANTHROPIC_BASE_URL`. It resolves the host in this order:

1. `--base-url`, when passed
2. the profile's `base_url`
3. `https://api.anthropic.com`

For commands of that kind, pass the flag or keep the host in the profile. `base_url` is one of the keys that `ant profile set` can write.